**Download Code Artifact Content**

Download Code Artifact Content, an endpoint in the Code section of Anthropic's Compliance API, streams an Artifact's current content as the response body. Delivery is in chunks, and there is no `Content-Length`. The path identifies the Artifact by `artifact_id` and ends in `/content`, without any version identifier.

```
GET /v1/compliance/apps/code/artifacts/{artifact_id}/content
```